# Reference card: availability and model support for MCP tunnels on Claude Platform

| Item | Value |
| --- | --- |
| Purpose | Calling private Model Context Protocol (MCP) servers from Claude Managed Agents or the Messages API |
| Scope | Connects those servers to a workspace |
| Platform and status | Claude API, research preview |
| Beta header | `mcp-client-2026-11-21` |
| Zero data retention (ZDR) | Not eligible |
| Access request | https://claude.com/form/mcp-tunnels |

## Supported models

| Family | Model IDs |
| --- | --- |
| Fable | `claude-fable-5-2`, `claude-fable-5-1`, `claude-fable-5` |
| Mythos | `claude-mythos-5-2`, `claude-mythos-5-1`, `claude-mythos-5`, `claude-mythos-preview` |
| Opus | `claude-opus-5-6`, `claude-opus-5-5`, `claude-opus-5`, `claude-opus-4-8`, `claude-opus-4-7`, `claude-opus-4-6`, `claude-opus-4-5-20251101` |
| Sonnet | `claude-sonnet-5-6`, `claude-sonnet-5-5`, `claude-sonnet-5`, `claude-sonnet-4-6` |
| Haiku | `claude-haiku-5-5`, `claude-haiku-4-5-20251001` |

## Terms of the preview

The feature comes "as-is". Anthropic promises nothing about uptime, support or continuity, and it may modify or discontinue MCP tunnels whenever it chooses. A second dependency sits underneath: the transport belongs to Cloudflare, a third-party network provider, and Cloudflare makes no availability commitment for it either.

## Not covered

People working in claude.ai cannot use a Claude Platform tunnel to reach the same servers. That product calls for a separate MCP tunnel in Claude Enterprise. Its network requirements and security model are its own, so the details that apply to a Claude Platform tunnel should not be assumed to carry over.